The training coordinator at an accounting firm wants to see whether staff picked up Claude in Office after her workshops. She searched the analytics JSON for "claude_in_office" and found nothing.

In the Claude API's Get Activity Summaries endpoint (`GET /v1/organizations/analytics/summaries`), Claude in Office activity sits under the prefix `office_agent_`. Each day's entry can hold `office_agent_daily_active_user_count` for the requested day, `office_agent_weekly_active_user_count` for the 7-day rolling window, and `office_agent_monthly_active_user_count` for the 30-day rolling window. Comparing the weekly count before and after a workshop date gives her the trend she wants.

If a search for `office_agent_` also comes up empty, the per-product breakdown is not enabled for her organization; the three fields are omitted until it is. The endpoint is available on a Claude Enterprise plan and needs an API key with the `read:analytics` scope.